**Q: Our service pins the Anthropic C# SDK at 12.60.0. Why did the major number jump to 13, and can I treat it as a routine bump?**

Treat it as a breaking upgrade. Version 13.0.0 of the Anthropic C# SDK, released on 2026-10-21, added support for a new API version, 2026-10-21, and that support was the item marked as a breaking change. The API version and the release happen to share the same date. Version 12.60.0 came out one day earlier, on 2026-10-20.

One later change matters if you move further into the 13.x line. Version 13.11.0 (2026-11-19) made building a client throw `AnthropicException` when your app contains a library compiled against a different major version of `Anthropic`. The fix is to upgrade or rebuild that library.